Omar runs a two-person translation agency and has described to Claude the cloud invoicing service he wants to connect. He has no wish to weigh a menu of hosting options and would like to be told which to use.

That is how Phase 2 of `build-mcp-server` is written. The skill, part of Anthropic's mcp-server-dev plugin for building Model Context Protocol (MCP) servers, tells Claude to "Be opinionated" and recommend one path based on the discovery answers. Its default is a remote streamable-HTTP MCP server, meaning a hosted service that speaks MCP over streamable HTTP. This is the recommended path for anything wrapping a cloud API. The skill states one exception: choose it unless the server must touch the user's local machine. Omar's invoicing service lives in the cloud and needs nothing from his laptop, so the default applies to him.